**I'm playing with the Claude Cookbook observability agent. After it reports a repo's CI status, I'd love to just say "the recent failures" in my next question without pasting everything in again. Is there a switch for that?**

There is: pass `continue_conversation=True` to `send_query`, the Python helper that the Observability Agent notebook (September 12, 2025) imports from `observability_agent.agent`. With that argument, the call picks up the previous conversation, so the new question can build on what came before.

In the notebook, the first query asked for the CI (continuous integration) status of facebook/react. The second then dug deeper:

```python
result2 = await send_query(
    "Are there any flaky tests in the recent failures? You can only make one tool call.",
    continue_conversation=True,
)
```

The phrase "the recent failures" refers back to the earlier exchange.